Image files in the Claude Files API can be referenced by `file_id` on all current Claude models, because every one of them supports images. Other file types carry no such blanket statement. A `file_id` works in a Messages request on the models that support the given file type, so model support for PDFs has to be looked up in the PDF documentation, and support for other file types used with the code execution tool has to be looked up in that tool's documentation.